Starting Claude Code from the repository root gives Claude access to every file in the repository. At launch, only the root CLAUDE.md instruction file loads into context. The CLAUDE.md files in subdirectories load on demand during the session. The root is the starting point to choose when tasks span multiple packages or subsystems.